**Q: I kicked off a Claude finetuning job on Amazon Bedrock from a notebook and now I'm just staring at it. How can I see from Python where it stands?**

Call `get_model_customization_job` on the `boto3` `bedrock` client and read the `"status"` key of the result. The August 2024 Claude Cookbook tutorial on finetuning Claude 3 Haiku uses this to check a job while it is training:

```python
import boto3

bedrock = boto3.client(service_name="bedrock")
job_name = "anthropic-finetuning-cookbook-training"

status = bedrock.get_model_customization_job(jobIdentifier=job_name)["status"]
```

For `jobIdentifier`, the tutorial passes the same name that it gave as `jobName` when launching the job with `create_model_customization_job`. The status call belongs to the `bedrock` client, whereas the separate `bedrock-runtime` client is the one used later to invoke the finished model.